"How an Anthropic field marketer uses Claude Code to send weekly personalized updates to every sales rep" is an article that Anthropic published on August 24, 2026. Its author, Adam Ward, works on Anthropic's marketing team. In it he describes how he uses Claude Code to turn one weekly sales report into a personalized Monday briefing for every account executive he supports.